A technical lead at a market research firm is estimating how much integration work it takes to turn interview recordings into text with Zoom. He wants to know how many calls his team has to wrap, and whether one file and a large backlog are handled the same way.

The Zoom AI Services Scribe API has six endpoints, according to the Scribe API reference in the partner-built Zoom plugin for Claude. One is synchronous:

```
POST /aiservices/scribe/transcribe
```

Its operation ID is `createFastAsr`, and its response carries the `result` directly. The other five sit under `/aiservices/scribe/jobs` and deal with batch jobs: they submit a job, list jobs, check one job's status, cancel a job and list a job's files. His estimate therefore covers one synchronous call plus five batch calls, all relative to the base URL `https://api.zoom.us/v2`.